# Design note: an Enterprise rollout where Claude Science runs on members' own computers

**Goal.** Claude Science's tools run code on each member's computer instead of in Anthropic's cloud. The organization is on an Enterprise plan with custom roles.

**Where the switches are.** An Owner uses **Organization settings > Claude Science**, available on Team and Enterprise plans after Claude Science is set up, though not yet for every organization. The defaults are **Cloud** On, **Remote Control** Off, and **SSH** On (shell commands over SSH are unsandboxed). **Members' computers**, a virtual machine on the member's own computer, is On for Team but is chosen during set-up on Enterprise, so we choose On.

**Turning Cloud off.** Claude Science's tools will then run code only in the places we allow. This doesn't stop Claude from running commands in the cloud, which is governed by **Cloud code execution and file creation** in **Organization settings > Capabilities**. We keep that on, because analyses and skills in chats fail to run without it. If we re-enable **Cloud** later, it needs **Chat and Cowork unified** on.

**Role for most analysts.** Running code on their own computer takes one permission, **Local code execution**.

**Role for members who run code directly** on a Mac, Windows PC, or Linux computer. They need **Local code execution**, **Claude Code**, **Claude Code cloud sessions**, and **Claude Code remote control**. At the organization level, **Remote Control** and **Members' computers** must both be on, and **Desktop** must stay on in **Organization settings > Claude Code**. Running directly gives files less protection, and it isn't offered to some organizations, including HIPAA organizations.